A hobbyist game developer plays on the same Mac she codes on, running macOS Tahoe. She wants to keep the system's Game Overlay on `Cmd+Esc`, but that means the keystroke never reaches VS Code, and the Claude Code extension ignores it.

She can leave the macOS setting alone and move the Claude Code VS Code extension to a different key through VS Code's Keyboard Shortcuts editor:

1. Press `Cmd+K Cmd+S` to open the Keyboard Shortcuts editor.
2. Search for `Claude Code: Focus Input`.
3. Assign a new binding.

One detail matters: the search results may list the command more than once. When that happens, she should give every row the same keybinding. This rebinding is the alternative to unchecking **Game Overlay** under **System Settings > Keyboard > Keyboard Shortcuts > Game Controllers** on macOS Tahoe and later.